Whether a user is an attendee or the host decides which call a React Native app makes to enter a Zoom meeting. A host starts the meeting, a path that uses a ZAK token, and the call for it is `startMeeting`. An attendee joins instead, through `joinMeeting`. The Zoom plugin for Claude, in the anthropics/knowledge-work-plugins repository, sets out this split as the third step of its React Native Meeting Embed flow.